Devon has just created a fresh Cargo project for a command-line tool that drafts commit messages with Claude. He knows that Anthropic has an official Rust library for the Claude API, but he isn't sure what to type to bring it in.

The library is the Anthropic SDK for Rust, whose crate name is `anthropic`. One command, run in the project directory, installs it:

```sh
cargo add anthropic
```

Before building, Devon should check that his machine has Rust 1.94.1 or later and a C compiler, which the default TLS library needs. His program also needs a tokio runtime for the default HTTP client. Since the SDK is pre-release software in public beta, he should expect that a future update may break his code and call for changes.